**A 200 response with a stop reason on a blocked Claude API request**

A 200 status from the Claude API does not always mean that Claude Opus 5, Opus 5.5, or Opus 5.6 answered the request. When the model's safeguards block a request and no alternative has been set up, the call still comes back with status 200, carries a stop reason, and is not re-run on a different model. This remains the behavior until the API customer has opted into and configured fallbacks.